**Q: I've been on beehiiv for years and most of my week goes into reworking posts and templates. A colleague told me that the Claude connector has separate tools for posts and for post templates, and one for pages too. Did she get that right?**

She did. The beehiiv connector in the Claude marketplace includes three tools named for posts: `duplicate_post`, `edit_post` and `edit_post_content`. A matching set of three is named for post templates: `duplicate_post_template`, `edit_post_template` and `edit_post_template_content`. For pages there is `edit_page`. Posts and post templates follow the same naming pattern, each with a duplicate tool, an edit tool and a separate edit tool whose name ends in `_content`.